`toolUseBlock.name()` in the Anthropic Java SDK returns the tool name carried by one of Claude's tool calls, represented by the beta type `BetaToolUseBlock`. For a tool defined as a Java class, the SDK by default builds that name from the class's simple name. It converts camel case to snake case and makes every letter lowercase, so the class `GetWeather` yields `get_weather`.

```java
if ("get_weather".equals(toolUseBlock.name())) {
    GetWeather tool = toolUseBlock.input(GetWeather.class);
}
```